**The advisor tool's two length controls**

The advisor tool (`advisor_20260301`, beta on the Claude API) lets a faster executor model consult a more intelligent advisor model mid-generation. It offers two ways to limit how much the advisor writes. One is a request in the prompt, which is soft: the advisor leans toward it but can go over. The other is `max_tokens` on the tool definition in a Messages API request, which is a hard ceiling per call. Pick `max_tokens` for a guaranteed cost or latency bound. Pick the prompt request, alone or alongside the cap, to favor brevity without risking a mid-thought cut.